**We're replacing our polling loop with webhooks for Claude Managed Agents. After verifying a delivery, what is my code responsible for?**

Your handler has three jobs. It branches on `data.type` to learn what happened, retrieves the resource using the ID field named for it, and returns any 2xx status so that the delivery counts as acknowledged. The retrieval is needed because payloads are thin, holding only the event type and IDs. For a session, use `data.session_id`, since `data.id` is deprecated. In a Flask route with the Python SDK, where the call is under `client.beta`:

```python
data = event.data  # event returned by client.beta.webhooks.unwrap()
match data.type:
    case "session.status_idled":
        session = client.beta.sessions.retrieve(data.session_id)
        notify_user(session)  # your own function
return "", 204
```